The Pipedrive connector for Claude lists four search tools for the Pipedrive CRM (customer relationship management system): `searchDeals`, `searchLeads`, `searchOrganization` and `searchPersons`. Leads are handled by three tools in the list. One is the search tool `searchLeads`, and the other two are `convertLeadToDeal` and `getLeadConversionStatus`, which deal with converting a lead into a deal and with the status of that conversion.